**My MCP App loads slowly, and sometimes it lands in the chat hidden behind whatever was already full screen. Is there a timeout?**

Yes, 15 seconds. Claude opens a new view (a rendered instance of your app's UI) for each tool call, and a view that supports `fullscreen` can replace an open full-screen view. To do so, it must send `ui/notifications/initialized` within 15 seconds of when Claude starts to load it. The MCP Apps SDK's `app.connect()` sends that notification. The clock includes reading the `ui://` resource and loading the view, not only your script's running time. A view that starts later appears in the conversation, behind the full-screen view.